**Q: I'm in the Claude Desktop third-party inference window with Claude API selected. I want Console sign-in, but which Credential kind is that? The names don't match what I expected.**

Select **Interactive sign-in**. In the in-app configuration window (**Developer > Configure Third-Party Inference…**), with **Inference provider** set to **Claude API**, each authentication approach maps to a **Credential kind** value:

- Claude Console sign-in uses **Interactive sign-in**.
- A static API key uses **Static API key**, and you enter the key in the **Claude API key** field.
- A credential helper, an executable that fetches a short-lived credential at runtime, uses **Helper script**, and you enter the helper's full path.

A static key lands on every device and can access files uploaded to its Console workspace, so create it in a workspace used for nothing else.